**No shortcut for a whole suffix such as `gov.uk`**

Matching every site under `gov.uk`, `co.uk` or `com` with one entry is impossible for web tools in Claude Managed Agents (beta header `managed-agents-2026-04-01`), because bare registry suffixes and top-level domains are refused. One-label names like `intranet` fail too, as do `localhost` and hosts that end in `.internal`, `.local`, `.localhost`, `.localdomain` or `.invalid`. IP addresses fail in every form, whether IPv4, IPv6, bracketed or shorthand like `127.1`. Credentials, whitespace, and a hyphen at either end of a label also invalidate a domain. These rejections apply equally to `allowed_domains` and `blocked_domains` on `web_search` and `web_fetch`.